Six is the number of skills listed for one deal-work plugin in the Claude marketplace. One skill handles a single company (company-lookup), one maps a market (competitive-mapping), one builds long lists (creating-tables), one finds outreach contacts (finding-contacts), one deals with company monitors (monitoring), and one narrows tables to ranked outputs (screening-and-shortlisting). The plugin that bundles them is Grasp.